Renaming a Claude Tag credential needs nothing but the new name, since omitted fields are preserved:

```json
{"display_name": "Customer records"}
```

Lists work differently, because a submitted `allowed_hosts` or `path_prefixes` replaces the old list entirely, so include the entries you want to keep. An `auth` object is swapped wholesale for `bearer` and `basic`, but merged field by field for `gcp_service_account_key` and `oauth2_jwt_bearer`, where `null` resets an optional field. These are the update rules for `POST /credentials/{credential_id}` under a Bundle in the beta, Enterprise-only Claude Tag API.